**Design note: responsiveness and cost in a research assistant on the Messages API**

*Context.* Our assistant already completes the tool loop, in which Claude calls one of our tools, our code runs it, and Claude receives the result. Problems that typically appear at this stage include a wrong tool choice, a call rejected by the backend, a frozen spinner, and input tokens that grow with every tool result. The Claude Academy course "Tool use with the Messages API" teaches which fix fits which of these problems. We see the last two, and this note addresses them.

*Decision 1: stream responses.* Users currently watch a spinner with no information. Streaming lets us display the tool Claude chose as soon as its name arrives, and the interface will show that name as a status line.

*Decision 2: adopt parallel tool use.* A single response from Claude can hold more than one tool call. We will run the calls in one response at the same time instead of one after another.

*Decision 3: reduce what input tokens cost.* Prompt caching and programmatic tool calling both cut the cost of input tokens in tool use. We will evaluate each of them on our longest conversations.

*Decision 4: add web search with a site list.* Instead of building our own search tool, we will give Claude the web search tool that Anthropic provides. A developer can restrict it to chosen sites, and we will restrict it to the publications our analysts already read.